"Can a smaller model do the legwork?" asks the lead developer of a weather app whose coding agent runs on Claude Opus 5.5 at `medium` effort.

Multiagent orchestration in Claude Managed Agents supports this: Claude Opus 5.5 orchestrates and hands work to Claude Haiku 5.5 subagents. Anthropic measured the trade on 134 coding tasks from October 21 to 23, 2026, against Claude Opus 5.5 alone at `medium`.

With no added prompt, the subagent setup cost 30% less (95% interval 27% to 33%) and passed 3.3 percentage points fewer attempts (0.8 to 5.8). With a delegation prompt as the orchestrator's system prompt, it cost 32% less (29% to 35%) and passed 4.2 points fewer (1.3 to 7.1).

These costs leave out session runtime and the evaluation's extra check on tool calls. Counting that check, the saving with the prompt is 27% (25% to 30%).